**How to sequence a device profile rollout around Claude Desktop v5.11492.0**

Release v5.11492.0 (2026-11-12) implied this order for administrators managing Claude Desktop through a device profile.

1. **Add the certificate list ahead of the update.** The release limited client certificates in the built-in browser and preview panes to sites in `builtinBrowserClientCertificateHosts`, and other sites requiring one stopped loading there. A proxy requiring one went in as `host:port`, or `*` if it asked during each site's own connection. Unmanaged devices could list nothing. The key went first on macOS, and in a Windows policy that set other keys.

2. **Update all devices before adding the remaining new keys.** Older Linux versions could refuse a profile over any unknown key, and older Windows versions refused one with only unknown keys. The settings made in Setup then stopped applying.

3. **Update before relying on `sensitivityLabels`.** On a Microsoft 365 entry of `managedMcpServers`, this field blocked Outlook email and Word, Excel, PowerPoint, PDF and MP4 files in OneDrive and SharePoint carrying the listed Purview labels. Versions before 5.1231.0 blocked only files, or nothing.

4. **Check whether the profile replaces Setup.** It did with `autoModeClassifierModel` or `enforceConsoleSignInOrgList`. With only `remoteFileDownloads`, `builtinBrowserClientCertificateHosts` or `deploymentLogo`, it did not.

5. **Handle the effects of a first profile.** A computer's first device profile blocked WSL sessions until `disableWslSessions` was `false` machine-wide. Where settings had been made in Setup, it also cut network access for Code's shell commands on macOS and Linux until `coworkEgressAllowedHosts` was set. If the profile left Setup's settings in place, that key belonged in Setup, since placing it in the profile would replace them.